Marcus teaches high school biology and wants a practice quiz for his unit on cells. A quiz isn't a document, a deck or a spreadsheet, so he assumes that he has to squeeze it into one of those formats before asking Claude.

He can simply describe what he needs. When asking Claude for an artifact, which is work that Claude builds and keeps open in a panel beside the chat, there are two routes. A person can specify the kind, such as a Claude Doc or a Claude Slides deck, or describe the work and let Claude pick what fits the task. When the work fits none of the standard kinds, like a quiz or a planner, Claude builds a custom artifact for it. Marcus writes, "Build a ten-question quiz on cell structure for my students," and leaves the format to Claude.